**Unknown `kid` on a Claude Managed Agents grant means it's forged, right? We reject those immediately.**

An unfamiliar `kid` can simply mean that your cached keys are out of date. Anthropic rotates the keys that sign workload authorization grants, the short-lived JWTs that identify an agent to your authorization server (beta, available by request). The `kid` header names the signing key, so when you see one you don't recognize, refresh the key set and look for it again. Do this only after the grant's `iss` matches a customer issuer that you stored.

Refreshing on an unknown `kid` is one of two triggers. Your server should also refresh the key set on a regular basis, whether or not an unfamiliar `kid` has appeared.